# How to connect a customer's bucket in the Claude Console (Enterprise Frontier Safeguards)

These steps are for an Organization Admin on Claude Platform whose customer holds their own Amazon S3 or Google Cloud Storage bucket under Enterprise Frontier Safeguards (EFS).

1. Open the Claude Console's Data retention page at `https://platform.claude.com/data-controls/retention` and make sure **Organization** is selected at the top.
2. Under **Storage destinations**, follow **Connect storage**.
3. Select **Use this storage destination exclusively for one of your customers**, then select that customer's user profile. Do this now, because the profile cannot be added to the bucket afterward. A bucket connected without it can receive data belonging to other customers.
4. If that checkbox is missing from the dialog box, do not continue. Cancel, and register the bucket through the Admin API, where the profile is passed as `user_profile_id` to `POST /v1/organizations/external_storage`.
5. At **Create in AWS** (for S3) or **Create in Google Cloud** (for Cloud Storage), hand your customer what the step displays. The customer runs it in their cloud.
6. Wait for the customer to confirm that the setup has been run. For Cloud Storage, allow 10 more minutes so the grants take effect.
7. Click **Test setup**. If you closed the dialog box while waiting, click **Finish setup** beside the bucket first to get back to it.

Until the test passes, the Console will not let you select the bucket for a workspace, so linking a workspace to this customer comes after step 7 succeeds.